**Worked example: laying out a small Claude Code plugin**

A developer is planning a plugin with five commands, four agents and three skills. To arrange the files, she consults component-patterns.md, which covers advanced patterns for organizing plugin components such as commands, agents, skills and hooks. The file is a reference in the plugin-structure skill of the plugin-dev plugin, found in Anthropic's claude-plugins-official GitHub repository.

**Commands.** Her five commands are at the same abstraction level and fall into no clear categories. That matches the reference's conditions for a flat structure, which it recommends for 5-15 commands. She places them in one directory:

```
commands/build.md
commands/test.md
commands/deploy.md
commands/review.md
commands/docs.md
```

The layout needs no configuration, is easy to navigate and gives fast discovery.

**Agents.** Her agents review code, generate tests, write docs and refactor code. The roles are distinct and do not overlap, responsibilities are clear, and users will invoke the agents manually. These are the conditions for role-based organization, which sorts agents by primary role:

```
agents/code-reviewer.md
agents/test-generator.md
agents/documentation-writer.md
agents/refactorer.md
```

**Skills.** Her skills hold broadly applicable reference knowledge. Topic-based organization is intended for knowledge-based skills, educational or reference content and broad applicability, so she adopts it. Each topic gets its own directory under `skills/` with a `SKILL.md`:

```
skills/api-design/SKILL.md
skills/error-handling/SKILL.md
skills/testing-strategies/SKILL.md
```